**Q: My graders only seem to check Claude's last reply. Can a plugin eval grader look at anything else?**

Yes. The final reply is just the default. In Claude Code's `claude plugin eval` (v2.1.269 or later), a `regex` grader chooses its input with `target`, and an `llm` grader, where a judge model applies a rubric, chooses it with `focus`. Both keys accept the same five values:

- `last_message`: Claude's final response text, the default
- `trace`: the session as JSON
- `files`: the paths Claude created
- `{ source: file, path: <path> }`: one workspace file's contents after the run
- `mock_calls`: each call Claude made to a mocked MCP tool, with its input and the mock's answer

```markdown
---
type: llm
focus: mock_calls
---
Claude passed the ticket number from the prompt.
```